**Q: So Austin Lau's /rsa workflow posts ads straight to Google Ads with nobody checking them?**

No. `/rsa`, the custom Claude Code slash command that Anthropic growth marketer Austin Lau created for Google's responsive search ads, starts a workflow that ends in a CSV file. That file is ready to upload directly into Google Ads after it undergoes manual review. According to Anthropic's January 2026 article about his work, the export contains the relevant campaign and ad group columns, along with 15 headlines and 4 descriptions per ad. Claude Code combines everything into the CSV once Lau feels the copy is right.